**Q: My MCP task in Claude Code shows `reconnecting…` under `/tasks`. Has the job died?**

Not necessarily. An MCP task is a long tool call that runs as a job on the MCP server. Status messages like `reconnecting…`, whether in the task's `/tasks` entry or in its closing transcript line, mean that Claude Code can't reach the server or the task. While one shows in `/tasks`, the job may still be running, and Claude Code keeps checking.

Some messages also outlast the problem. The `300s` messages, such as `server '<name>' did not reconnect within 300s`, and the configuration messages stay on the entry even after contact returns. Seeing one of those doesn't prove that the server is still unreachable.